Multi-agent workflows where configs route to each other are represented in LaunchDarkly as agent graphs: directed graphs in which configs are joined by edges with handoff logic. A user building that kind of workflow with Claude can create and manage the graphs through a skill in the LaunchDarkly plugin, which is named `agent-graphs`.